After importing from claude.ai, an account manager sees two "Northwind" projects in Claude Desktop on third-party (3P), the mode that works with her company's inference provider. She wants to know what each button does before clicking one.

**Merge into existing** moves the imported project's chats and sessions into the Northwind project she already had, and removes the duplicate. It fits when both projects cover the same client work and she wants one place for it.

**Keep separate** leaves both projects as they are. The imported one keeps a numbered name, such as **Northwind (1)**, and Claude Desktop stops offering to merge it. That suits two projects that only happen to share a name, but she should decide knowing that the merge offer goes away.